**Halfway through a long Claude Code task I want a different model. Do I have to wait for the turn to end before switching?**

No. Send `/model` while Claude is working; it isn't held in the queue, and Claude Code runs it at once. The new model is used starting with the next request Claude Code makes in that same turn, so the remaining work in the turn runs on your new choice.

One step can come first: Claude Code may display a cache warning. If it does, the switch applies after you confirm it. This differs from `/effort`, whose new level applies to the next message you send.